`cma-server-upstream` gates server startup on a Kubernetes install of self-hosted Claude Managed Agents: a new server pod doesn't start while this Secret lacks the model gateway's key. Add the key before `helm install` or `helm upgrade`, under the name that `env` gives in `inference.credentials`, such as `LLM_GATEWAY_KEY`. The name takes capital letters, digits and underscores, and the chart refuses one that it or the server uses for something else, such as `HTTPS_PROXY`. With `earlierNames: true` in the server values file, the Secret has another name.